# Troubleshooting: Claude Code auto mode blocked a delete

**Symptom:** Claude Code is in auto mode, where a classifier model reviews actions in your place, and a cleanup command was blocked. Compare the command with these default rules.

**The target is a shell variable.** A recursive forced delete such as `rm -rf "$VAR"` or `Remove-Item -Recurse -Force $dir` is blocked when the variable isn't assigned in the conversation the classifier sees, because the classifier can't tell what would be removed. A glob rooted at such a variable is treated the same way. Name the exact path yourself, or have Claude re-run the delete with the resolved literal path written into the command. A glob directly under the variable, as in `rm -rf "$VAR"/*`, is a critical path, which Claude Code covers with a separate rule.

**The target is shared scratch space.** In `/tmp`, `$TMPDIR`, or another shared scratch or cache directory, deleting by wildcard, glob, or age filter is blocked. The rule concerns deletes that don't use a specific named path.

**The target predates the session.** Irreversibly destroying files that existed before the session is blocked. Tearing down a stateful resource that Claude didn't create in the session is also blocked when you didn't name it and no more specific deletion rule applies.

**The cleanup uses Git.** `git clean -fd`, `git reset --hard`, `git checkout -- .`, `git restore .`, `git stash drop`, and `git stash clear` are presumed to discard uncommitted changes. Force pushes are blocked as well.

**The cleanup uses infrastructure tooling.** The defaults cover `terraform destroy`, `pulumi destroy`, `cdk destroy`, `terragrunt destroy`, and applying any plan that destroys resources. Applying changes to a protected infrastructure-as-code (IaC) scope and draining and removing cluster nodes are blocked too.